An airline support assistant is one of Claude Platform's examples of a non-promptable offering, one of two classes (the other is promptable) for products built on Claude. End customers ask questions in their own words. The answers are drawn only from the developer's flight data, policies, and the customer's bookings. Each answer is checked against those sources before display, and other requests are declined. With these conditions in place, the reason for the classification is limited output.